**Briefing: How Work Moves Between Agents in the anthropics/financial-services Templates**

**Scope.** Anthropic's anthropics/financial-services repository provides ten Claude Managed Agent templates: earnings-reviewer, gl-reconciler, kyc-screener, market-researcher, meeting-prep-agent, model-builder, month-end-closer, pitch-agent, statement-auditor and valuation-reviewer. Work moves in two ways: downward from a named agent to its workers, and across from one named agent to another.

**Downward: delegation.** Each named agent acts as an orchestrator over three leaf workers (subagents), and only one worker per template has the `Write` tool. An `agent.yaml` manifest lists a worker by its own manifest file, and the deploy script replaces that reference with the ID of the agent it created:

```yaml
# manifest
callable_agents: [{manifest: ./subagents/x.yaml}]
# resolved
callable_agents: [{type: agent, id: <created-id>, version: latest}]
```

**Limit on delegation.** According to the repository's managed-agent README, `callable_agents` (multi-agent delegation) is a research preview with support for one delegation level. Orchestrators can call workers. Workers have no ability to call further subagents.

**Across: handoffs.** Named agents never call each other directly. An agent that needs another one emits a `handoff_request` in its output. A router outside the agent then delivers the request to the target session as a new steering event, the kind of message used to direct these agents. That router can be the repository's `scripts/orchestrate.py` or the firm's own Temporal, Airflow or Guidewire event bus.

**Controls in the reference router.** The `orchestrate.py` script hard-allowlists the targets and schema-validates the payloads. Its header comment sets out the threat model.